A developer who opens a Go repository and asks Claude for help with the Claude API doesn't have to state the language. The presence of `go.mod` is enough for Go documentation to be loaded, just as `tsconfig.json` brings in TypeScript material and `requirements.txt` brings in Python material. A repository that mixes several languages prompts a question from Claude about which is relevant. This automatic detection from project files is a feature of the `claude-api` Agent Skill.